# How to limit Claude Tag to certain roles on the Enterprise plan

Claude Tag, Claude working in Slack channels with its own tool accounts, is open by default to anyone in a connected Slack workspace. An Enterprise organization can restrict that by role.

1. Open the Claude Tag page in claude.ai's Organization settings and click Edit on the Who can tag Claude row. You can also start from the Slack page: its Advanced tab has an Access group with the same row, and Edit there sends you to the one setting on the Claude Tag page. Organizations beneath a parent enterprise organization will also see Restrict to your verified domains in that group.
2. Choose Only roles with Claude Tag access and click Save.
3. Check your roles. All built-in Enterprise roles grant the Claude Tag in Slack capability, so if you have no custom roles, the result is simply that members of your organization can use Claude Tag and others cannot.
4. For a narrower group, create a custom role that grants or withholds that capability.

The choice also affects Slack Connect channels, which your workspace shares with another company. Where Claude Tag answers in one, the other company's people can normally ask it for help with its connectors there. An Enterprise organization set to Only roles with Claude Tag access is the exception. Those people can still read its replies, so treat the channel's instructions and whatever Claude Tag can use there as available to them, and remove the channel from unwanted bundles before enabling Claude Tag in it or sharing it.

Restricting by role governs only who can address Claude Tag. Which channels respond depends on each scope's switch, version and guest setting, and only access bundles bound to scopes control credentials.